**Stopping repeat downloads of unchanged skill files**

Each time a user opens a skills list in the Claude Office add-in, hosted admin-provisioned skill files with no checksum are downloaded again, as they are on any other load of the bootstrap `skills` array. Supplying the file's SHA-256 hash, written as 64 hexadecimal characters, lets a pane reuse its copy until the hash differs. The add-in also checks downloads against the hash and rejects mismatches. In Claude for M365 on third-party platforms, the hash goes in each `url` entry's `sha256` field.